Before valuation begins on an initiation report, the financial model has to pass six checks. Historical financials must have been provided or, if needed, extracted; the Excel file must open; all six essential tabs must exist; 3-5 years of history must be included; the projections must extend 5 years forward; and the Bull, Base and Bear scenarios must be finished. This list is the verification step that closes Task 2 (Financial Modeling) ahead of Task 3 (Valuation Analysis) in the initiating-coverage skill of Anthropic's financial-services repository.